**Which rules apply when Claude Tag opens a page**

Adding a domain entry, blocking a domain, or applying a connector changes what happens to a request that a sandbox command like `curl` sends through Agent Proxy, because such requests are subject to the proxy's rules. In an Anthropic-hosted Claude Tag environment there is a second route that those three settings don't touch. On it, only the network access setting of the environment the session runs on determines which pages open. That route is Claude's built-in fetch tool.